**Got my VoyageAI key. Where does it go, and does it replace the Anthropic one?**

It goes in your project's `.env` file, the file that holds environment variables, and it sits alongside `ANTHROPIC_API_KEY` instead of replacing it. Add this line, with your real key in place of the placeholder:

```bash
VOYAGE_API_KEY="your_key_here"
```

After that, the file holds both keys:

```bash
ANTHROPIC_API_KEY="MY_KEY"
VOYAGE_API_KEY="MY_KEY"
```

You have two entries because Anthropic doesn't currently provide embedding generation, so the embeddings come from VoyageAI, which needs a separate account and key. In Python, calling `load_dotenv()` from `dotenv` loads the file before you create the VoyageAI client.